**Upload skill and Edit skill around a Claude for M365 swap undo**

**Upload skill** and **Edit skill** are the fallbacks in Claude for M365 when the Skills menu has no **Save to claude.ai** option and IT is about to undo a store swap on Windows, which removes restored skills from the add-in. **Upload skill** lets the user add a skill's original file again afterward. That doesn't work for a skill that Claude drafted or that the user edited, since no up-to-date file exists. For those, the user hovers over the skill, clicks the pencil icon (**Edit skill**) and copies the text before the undo.